# Troubleshooting Claude Agent SDK agents: four symptoms

**The agent stops following a rule from the first prompt.**
Compaction is the likely cause. In a long session, the SDK swaps older messages for a summary, and specific early instructions may drop out. Put the rule in CLAUDE.md and load that file with `settingSources`. CLAUDE.md content is injected again with each request, which an initial prompt is not.

**Context is already heavily used before the first action.**
Look at your MCP servers. MCP tool search normally defers their tool schemas and fetches them on demand. With tool search off, or after a fallback to upfront loading, each server contributes its entire set of schemas to every request. A few servers that expose many tools are enough to consume significant context.

**The subtype is `success`, but `result` is an error message or blank.**
On a `ResultMessage`, `success` means that the loop ended, which differs from the task being finished. When a failed API request ends the loop, for example a failed sign-in or a rate limit, `is_error` is `true`, the subtype is unchanged, and `result` contains the error text. That text can be empty. Test `subtype` and `is_error` before using `result`, and remember that the error subtypes do not provide `result`.

**A TypeScript streaming input session throws at the end of the loop.**
An error result does not kill a streaming input session: it stays alive and takes more messages, unless the session crashed. In TypeScript, however, the loop over `query()` throws if the last response ends in an error result. Surround the loop with a try block when later code has to run.